Through the beta MCP connector in the Messages API, a supported model such as `claude-opus-5-6` calls a connected Model Context Protocol (MCP) server's tools when the user's request maps to what a tool's description says it can do. The match may be explicit, as in "search Jira for open bugs", or implicit, as in "what's blocking the release?" while a Jira server is attached. A developer can use the system prompt to steer how readily these calls happen.